**Lab exercise: read an outcome's verdict, then save its file (Python SDK)**

*Setup.* You have a Claude Managed Agents session (beta) in the variable `session`, an Anthropic client in `client`, and an outcome already defined, meaning a task plus a rubric that a grader scores.

*Part 1: status.* You could listen for `span.outcome_evaluation_end` on the event stream. This lab polls instead, which over HTTP means calling `GET /v1/sessions/{session_id}` and reading `outcome_evaluations[].result`. Run the Python equivalent several times:

```python
session = client.beta.sessions.retrieve(session.id)

for outcome in session.outcome_evaluations:
    print(f"{outcome.outcome_id}: {outcome.result}")
```

Before an evaluation completes, the value after the colon is `pending`, `running` or `evaluating`. A passing outcome prints a line like `outc_01a...: satisfied`.

*Part 2: files.* The agent puts its output in `/mnt/session/outputs/` inside the sandbox. The Files API gives you access: list first, with the session ID as `scope_id`, and download by file ID second.

```python
files = client.beta.files.list(scope_id=session.id, betas=["managed-agents-2026-04-01"])
for file in files:
    print(file.id, file.filename)

if files.data:
    content = client.files.download(files.data[0].id)
    content.write_to_file("/tmp/output.txt")
```

*Questions and answers.*

1. Why does the list call use the `beta` namespace and pass `betas`? Filtering by `scope_id` requires the `managed-agents-2026-04-01` header on that request.
2. What does `if files.data:` protect against? It stops the code from indexing into an empty list.
3. The session is idle and the list is empty. What next? Wait briefly and list again, since files sometimes show up a few seconds after the session goes idle.
4. Can a listed file be partially uploaded? No. Its presence in the list means that the upload has finished.